AI Fluency for Scientists, a beta course on Claude Academy, has learners build three things. The first is a workspace where Claude already knows their research, so they stop explaining it. The second is an agent that finds the new papers in their field and reports to them every week. The third is a five-task benchmark that shows whether a new model is better at their work.